**I built a test set from quick one-line support chats on Claude Fable 5.1. Good enough for testing preserved thinking?**

It may be empty for this purpose. Claude Fable 5.1 uses adaptive thinking, and at its default effort it often answers a short turn with no `thinking` block at all. A set made of short exchanges can therefore contain no thinking anywhere. Preserved thinking, the Claude API check that invalidates replayed thinking after you edit earlier turns, only acts on thinking blocks that get sent back, so such a set would show zero breaks whatever your harness does. Count the blocks in the assistant turns first. If they are missing, recapture with tasks that need reasoning or with `output_config.effort` raised.